`openWorldHint` is an optional boolean in the `ToolAnnotations` interface, which describes a tool to clients in the Model Context Protocol (MCP) specification version 2026-07-28. The value `true` indicates that the tool may interact with an "open world" of external entities. The value `false` indicates a closed domain of interaction. The default is `true`. As a hint, it is not guaranteed to describe the tool faithfully.

```json
"annotations": {
  "openWorldHint": true
}
```